When choosing between the default UI and a custom UI for an Android app built on the Zoom Meeting SDK, one recommendation is to start with the default. Once the SDK has been initialized and authenticated, the next target is a first successful join in the default UI, and a switch to custom UI is reserved for cases where control over the user experience is required. That advice comes from the Meeting SDK Android Guide, which ships in the partner-built Zoom plugin for Claude in anthropics/knowledge-work-plugins.